**Q: How granular do connector controls get on Claude Enterprise custom roles? Is it all-or-nothing per app?**

It goes down to the individual tool. On the Connectors tab of the role editor, you can apply a level to all connectors, to each connector, or to each tool on a connector. There are three levels: Always allow, Always ask, and Blocked. To work tool by tool, set the connector itself to Custom, which lets you choose a level for each of its tools separately. You could, for example, set Jira to Custom, leave some tools on Always allow, and block others. That connector-level Custom option is distinct from the "Custom" member role, which a member must have for these permissions to apply.